Software that consumes a model's answer as data needs that answer to arrive in a known JSON layout. On Claude Platform, the way to get one is to send the layout along with the prompt. The request carries a JSON schema, and the reply from a supported model such as `claude-opus-5-5` conforms to it. This capability is called structured outputs. Its status is stable, and the schema is supplied by the developer as part of the request.